**Smoke eval**

A smoke eval is a subset of a full eval suite, small enough to finish while you wait. It runs in CI (continuous integration) on each pull request, and its score passes or fails a check. In Claude Academy's example, recorded in August 2026, the fictional firm Meridian picks 10 of its 50 cases so that every kind of report is covered, then runs them on Claude Haiku 4.5 in about a minute. Meridian's threshold, the lowest passing score, is 88%, which means nine of the ten cases have to succeed.